**Decision guide: does Analytics Agent fit the question?**

Analytics Agent, a plugin in the Claude marketplace, answers plain-English questions about a user's data. Four checks show whether it suits a given task.

**1. Is the answer a number?** The plugin's `ask` skill is meant for questions that need a number from data. Totals, rates and trends are the examples in the listing, along with "how do we calculate this?". The skill gets the number and presents it as a card that shows how it was calculated.

**2. Where does the data live?** Snowflake and Databricks are named as supported. Other warehouses and databases also work, on the condition that the user's AI tool can query them. Data held in CSV files or SQLite files is supported as well. For a database that is not named, the thing to check is whether the AI tool can query it.

**3. Does the task read data or change it?** The marketplace listing says of the plugin: "It only sends SELECT statements." SELECT is the SQL statement used to retrieve data. Going by that claim, Analytics Agent suits a task that asks what the data says, and a task that needs some other kind of SQL statement falls outside what it sends.

**4. Is the reasoning wanted along with the figure?** Analytics Agent returns the number together with how it is calculated and what it is based on, so a user who needs to see the method gets it in the same answer.